For a hotel group's admin portal, a developer is designing a table that tracks recommended Claude security settings. His first schema has two required columns, "what we have" and "what we should have", and treats every row alike.

Security posture in claude.ai, whose data the Compliance API exposes, models this more loosely. Each recommended setting or practice is called a control. A control can have a current value, `current_value`, and a recommended value, `desired_state`, so he should make both columns optional.

Every control is also one of three kinds. An automatic control, such as `sso_enabled`, is checked by comparing the two values unless a person's recorded statement, an attestation, is in effect. A manual control, such as `oauth_conditional_access`, is decided by a person. An information-only control, such as `allowed_invite_domains`, has no recommended value and is not rated.